**The `cost` object in Get Cost By Dimension**

The `cost` object belongs to a row returned by Get Cost By Dimension (`GET /v1/organizations/analytics/cost`), the beta Claude API endpoint for cost in USD. Its value in the example response is:

```json
{
  "amount": "41280.000000",
  "currency": "USD",
  "list_amount": "51600.000000",
  "requests": 128
}
```

Both `amount` and `list_amount` are decimal strings wrapped in quotes, `currency` is the string `"USD"`, and `requests` is a plain JSON number.